How many suggested lines has the team kept, and what share of Claude Code's suggestions gets accepted? The metrics "Lines of code accepted" and "Suggestion accept rate" answer these questions for the whole organization. "Activity trends" charts active users and sessions day by day, "Lines accepted over time" splits accepted lines into daily figures, and "Top commands" shows which Claude Code commands see the most use. All five appear on the Usage tab of Claude Code analytics, where the numbers are refreshed daily.